**We're moving our MCP server to Streamable HTTP, but some users still run clients on the old SSE transport. How do we keep them working?**

Run both transports side by side. A Model Context Protocol (MCP) server that wants to support clients on the deprecated HTTP+SSE transport (protocol version 2024-11-05) should continue hosting both of that transport's endpoints, the Server-Sent Events (SSE) endpoint and the POST endpoint. Alongside them it hosts the new MCP endpoint, the single POST path that Streamable HTTP defines, such as `https://example.com/mcp`.

Merging the old POST endpoint and the new MCP endpoint into one is also possible, but it may introduce unneeded complexity. Bear in mind that HTTP+SSE is eligible for removal in a future revision.